After a catering group brought its employees' accounts into one organization, a developer wrote a script to count how many staff had personalized Claude. It reads the Compliance API's user preferences endpoint. A chef insisted she had saved fresh instructions that morning, yet the script showed none for her.

The empty result may be deliberate. On January 5, 2027, the user preferences endpoint, which is in beta, began withholding some members' saved instructions. Two situations are involved: members who were part of a domain claim, and members who started moving their personal account's data into an organization. Only some members in those situations are affected. They appear to have no instructions, even if they save new ones later, so asking the chef to save again won't help. The script should not treat an empty result as proof that a member has no instructions.